With a finished key policy saved as `key-policy.json`, an engineer can create the encryption key for a Claude Platform on AWS workspace without opening the AWS KMS console. Substitute the key's region for `<REGION>` and run:

```bash
aws kms create-key \
  --region <REGION> \
  --description "Anthropic CMEK" \
  --key-usage ENCRYPT_DECRYPT \
  --policy file://key-policy.json
```

That single AWS CLI call, `aws kms create-key`, produces the KMS key used for CMEK (customer-managed encryption keys).